**`compaction.triggers`: default, minimum and requirement**

Each entry in `compaction.triggers` pairs a model ID with a token count. On a self-hosted Claude Managed Agents server, a turn on that model compacts its history when the context reaches the count. Without an entry, the trigger sits at about 90% of the model's context window. The lowest accepted value is `50000`, and every model named must support compaction. The setting is file only, so no environment variable sets it.